# Timeline of a GPL v3.0 violation and reinstatement

This hypothetical sequence applies the GNU General Public License v3.0, whose text the anthropics/skills repository includes for FFmpeg 7.0.2 in THIRD_PARTY_NOTICES.md.

**Receipt.** A distributor obtains a Program whose notice says it is governed by the License along with a non-permissive term outside the six kinds that section 7 lists. Such a term is a "further restriction" within the meaning of section 10, and the distributor may remove it. Material under a license document with a further restriction could still be added if that document permits relicensing or conveying under the GPL and the restriction does not survive.

**Modification.** The distributor adds code with its own additional terms. Section 7 requires a statement of those terms in the relevant source files, or a notice of where to find them, whether they form a separate license or are stated as exceptions.

**Violation.** Relying only on 6(d), it sells downloads of the object code and bills again for the Corresponding Source, the source code needed to generate, install, run and modify the work. Subsection 6(d) allows a charge for object code, but equivalent access to the Corresponding Source must come in the same way, through the same place, at no further charge. Under section 8, an attempt to propagate or modify other than as expressly provided is void and automatically terminates the distributor's rights, including patent licenses under the third paragraph of section 11.

**Cessation.** The distributor drops the extra charge and ceases all violation. Recipients need not be made to copy the Corresponding Source. The license from each copyright holder is reinstated provisionally, unless and until that holder explicitly and finally terminates it.

**Sixty days after cessation.** If a holder has failed to notify the distributor of the violation by some reasonable means before this point, that holder's license is reinstated permanently.